Bookmarks, a ledger, notes, proposals and run records make up the state of the daily-brief agent in the anthropics/claude-quickstarts repository. Of the two memory stores that its Claude Managed Agents deployment attaches, the one holding this state is given `access: read_write`, while the preferences store is `read_only`. The agent is told what it contains through the instructions "Your state. Bookmarks, ledger, notes, proposals, and run records." In `deployment.md`, the entry appears under `resources` with the path `./memory_store_state.yaml`.